To judge how much a Model Context Protocol (MCP) extension may still change, who signs off on its changes, and what stability to expect, an implementer looks at the extension's stage. The path starts at Experimental, can continue to Beta, and then leads either to Stable as an extension or to promotion into the core specification. These stages come from SEP-3392, "Extension Lifecycle", created on 2026-09-25 and now Final. Where the protocol has since changed, the current specification and its changelog take precedence.